Fatima's company already hosts a server that exposes its expense system's tools over MCP. She has been emailing the address to each customer, and she would like it to travel with the add-on she is packaging for Claude.

A Claude plugin can include a remote MCP server as a connector. Fatima creates `.mcp.json` at the plugin root and references the server by URL:

```json
{
  "mcpServers": {
    "expenses": {
      "type": "http",
      "url": "https://mcp.example.com/mcp"
    }
  }
}
```

She replaces the URL with her own server's address, because no server exists at `mcp.example.com` and the example fails to connect in testing. API keys and other secrets stay out of the file, since every person who installs the plugin receives its files. The file is optional: a plugin that has only a skill leaves `.mcp.json` out.